`mcpb pack` is the command that packages an existing MCP (Model Context Protocol) server as a desktop extension for Claude Desktop. A desktop extension is a single-click installable package for a local MCP server. Before packaging, the developer adds a manifest.json file with the required metadata to the MCP server's directory. The packaging step is then:

```
mcpb pack
```